**Planning our trail for Claude Managed Agents on Claude Platform on AWS. Is everything under Managed Agents one CloudTrail category?**

It splits in two. Most Claude Managed Agents operations are classified as Data events, which AWS CloudTrail records only after you explicitly configure data event logging, at additional CloudTrail cost. Vault operations and webhook operations are the exceptions. They are Management events, and CloudTrail logs those by default.

Several other Claude Platform on AWS operation types share that default-logged Management category: workspace, external key, telemetry destination, compliance, and rate limit increase request operations. With no data event configuration, your trail would show vault and webhook activity alongside those, while the remaining Managed Agents activity stays unrecorded.